**`exclude_dynamic_sections` on `SystemPromptPreset`**

`exclude_dynamic_sections` is an option that version 0.1.57 of the Claude Agent SDK for Python added to `SystemPromptPreset`. It moved the dynamic sections out of the system prompt, meaning the parts specific to each user: working directory, memory and git status. With those sections relocated, prompt cache hits across different users became possible, a capability the release named cross-user prompt caching.